Hunting for the missing date, a developer of a dog-training Q&A app has spent half an hour searching. Her old setting was `claude-haiku-4-5@20251001`, and she assumes Claude Haiku 5.5 needs a similar ending.

It doesn't. On Claude Models on Google Cloud (Google managed), the Claude 5-series Opus, Sonnet and Haiku model IDs carry no date suffix:

- Claude Opus 5.6, 5.5 and 5: `claude-opus-5-6`, `claude-opus-5-5`, `claude-opus-5`
- Claude Sonnet 5.6, 5.5 and 5: `claude-sonnet-5-6`, `claude-sonnet-5-5`, `claude-sonnet-5`
- Claude Haiku 5.5: `claude-haiku-5-5`

She sets `model="claude-haiku-5-5"` in her Python SDK call and leaves it at that. These models are newer than Claude Sonnet 4.6, so the client must use a global or multi-region endpoint, since regional endpoints don't serve them. Should she try `claude-opus-5-6`, her project needs data sharing turned on or zero data retention approved for that model; otherwise requests return a 403 error.